For Claude Mythos 5, async tools are listed on five platforms: the Claude API, Claude Models on Google Cloud (Anthropic managed), Claude Models on Google Cloud (Google managed), Microsoft Foundry (hosted on Anthropic), and Amazon Bedrock. Async tools are the Messages API feature in which a `tool_result` block with `status: "running"` leaves a slow call open until its outcome is ready. Three platforms don't list Claude Mythos 5 for the feature, namely Amazon Bedrock (bedrock-runtime), Claude Platform on AWS, and Microsoft Foundry (hosted on Azure).